The escalation split for Claude Enterprise spend caps defines who decides on requests for more usage. It should be settled at the time the caps are set, not after the first request arrives. Name the Owner who approves routine requests, and agree on the approval range with the budget owner up front. Anything that would move a group cap or the organization ceiling is the budget owner's call, with the usage story attached. Members knowing that the loop exists matters more than the exact split.